**If I swap in a new implementation of a tool with `AddTools` in the Anthropic Go SDK's tool runner, the old handler still serves the call Claude just made, right?**

No, the new one does. `runner.AddTools` has two effects with different timing. The model receives each tool's full definition with the next request. The runner itself starts using the tool straight away, in place of any earlier tool that had the same name. So when the message you are currently handling already contains a call to that name, the call runs the newly added tool.

```go
runner.AddTools(dbQueryTool) // replaces any earlier tool of the same name immediately
```

`AddTools` requires the `inline-tools-2026-09-15` beta in the request's `Betas`, and the runner does not add it for you.